**"We keep everything in code. Is the federation setup an exception?"** A platform engineer explains that a pipeline for the Anthropic Terraform provider needs a service account, a federation issuer and a federation rule, and assumes that all three must be set up by hand.

They don't have to be. On the Claude API, Terraform can create all three. A person does it once at a terminal, signed in with organization admin scope:

```sh
ant auth login --profile admin --scope org:admin
terraform apply
```

The configuration you apply declares the `anthropic_service_account`, `anthropic_federation_issuer` and `anthropic_federation_rule` resources, typically with the team's workspace and the account's membership in it. After that single apply, the pipeline authenticates through the rule. One kind of rule is different: a rule with the `org:admin` scope is created in the Claude Console.